# Test plan for a Claude API tool loop in Python

The function under test drives client-executed tools, meaning tools that the application runs. `send`, `stop_reason_of`, `tool_use_blocks`, `run_tool`, `extend` and `handle_stop` are the application's own helpers, and tests replace `send` with scripted responses.

```python
def run_agent(messages, tools):
    response = send(messages, tools)
    while stop_reason_of(response) == "tool_use":
        results = [run_tool(b) for b in tool_use_blocks(response)]
        messages = extend(messages, response, results)
        response = send(messages, tools)
    return handle_stop(response)
```

1. **First request.** It includes the `tools` array and the user message.
2. **Several calls.** A response can hold one or more `tool_use` blocks. Script two, and check that both run and both outputs become `tool_result` blocks.
3. **Follow-up contents.** `extend` must produce the original messages, the assistant's response, and a user message holding the `tool_result` blocks.
4. **Repeated rounds.** Two `"tool_use"` responses in a row lead to two passes.
5. **Exits.** Every other stop reason leaves the loop. Script `"end_turn"`, `"max_tokens"`, `"stop_sequence"` and `"refusal"`, and confirm that `handle_stop` tells a final answer from a stop that needs handling.
6. **Server tools, if enabled.** Anthropic runs these, and the response shows them in `server_tool_use` blocks. Usually execution is complete and the application reads the answer. Cover the main exceptions: a paused loop (`"pause_turn"`) and a turn that also calls a client tool. No test should expect a `tool_result` written by the application for a server tool.

**Out of scope.** This function doesn't support async tools, the optional approach for a slow user-defined tool in which the application sends a `tool_result` before the tool finishes and delivers the output later. Adopting them means changing the loop.